A subtitle-service startup treats sign-offs on its Claude security items as permanent, filing each one in a wiki page titled "Settled." The developer who maintains the wiki is asked whether anything there will ever need another look.

Most likely it will. When someone saves an attestation (a recorded statement about a control) on the Security posture page in claude.ai Organization settings, it receives an end date 90 days after the save. The only way for it to have none is for the person saving it to choose to save without an end date. Once the end date (`review_date`) arrives, an automatic control's result follows its check again and a manual control becomes Not attested. The wiki should track an end date per attestation and allow a blank one. An attestation can also end earlier, for example when someone clears or changes it.